Enabling the code execution tool was a precondition for a Claude Platform beta that opened on October 16, 2025. With that tool on, Claude could dynamically load organized folders holding scripts, resources, and instructions, and use them for specialized tasks. These folders were called Skills, and the feature was Agent Skills, released as the `skills-2025-10-02` beta.